A campsite finder built in Ruby should show each of Claude's turns as it arrives and leave room for the developer's own code between turns. She still wants the SDK to execute the search tool for her.

The Ruby SDK's tool runner (beta) can be advanced one turn at a time. Create it with a model, a token limit, tool instances and the opening messages, then call `next_message` inside `loop do`. This example uses Claude Opus 5.6 (`claude-opus-5-6`), and `SearchDocuments` is the app's own tool class:

```ruby
client = Anthropic::Client.new
runner = client.beta.messages.tool_runner(
  model: Anthropic::Model::CLAUDE_OPUS_5_6,
  max_tokens: 1024,
  tools: [SearchDocuments.new],
  messages: [{role: "user", content: "Find lakeside campsites with showers"}]
)

loop do
  message = runner.next_message
  break unless message

  puts message.content
  break if message.stop_reason != :tool_use
end
```

The loop has two exits. The first fires when `next_message` gives back no message, and the second when the turn ended for a reason other than a tool call.